**Q: Which span attributes hold the actual prompt and reply for a Claude Messages API request?**

Look at the `anthropic.messages.create` server span, the OpenTelemetry span that the Claude API emits for a request that creates a message. With the content mode set to Full content, which adds prompts and responses to spans, it has three relevant attributes:

| What you want | Attribute |
|---|---|
| System prompt | `gen_ai.system_instructions` |
| Messages in the request | `gen_ai.input.messages` |
| Response | `gen_ai.output.messages` |

Note that the system prompt has its own attribute, separate from the request's messages. In the default mode, Metadata only, spans leave out prompts and responses, so Full content is needed to read them.